**Claude Code features that add little to the main session's context**

Automation that executes outside the conversation uses no context at all unless it hands output back, and in Claude Code that describes hooks. Work kept apart from the main session, starting at spawn time from fresh context plus specified skills, is done by subagents; a fork is the variant that starts from the parent conversation instead. Diagnostics that appear after edits and symbol locations fetched on lookup cost little and cut down on file reads elsewhere. They come from code intelligence, Claude's link to a language server.